# Troubleshooting: Claude Desktop on 3P doesn't use the Bedrock base URL from a bootstrap server

**Symptom.** A bootstrap server, the server at `bootstrapUrl` that delivers configuration values to Claude Desktop on 3P, sends `inferenceBedrockBaseUrl`, but the value doesn't take effect for Amazon Bedrock requests.

**Check 1: the origin.** This key is origin-pinned. When a bootstrap server delivers the URL, it has to share the origin of `bootstrapUrl`, or Claude Desktop drops it. A server on `https://config.example.corp` that sends `https://bedrock-proxy.example.corp` fails this rule. The limit is lifted when `bootstrapOidc` is set.

**Check 2: user approval.** The key is also consent-required. A bootstrap-delivered value applies only once the user has approved it, unless machine-scoped device management set the bootstrap server's address. The `trustBootstrapDelivery` key overrides that default. `inferenceBedrockSsoStartUrl`, `inferenceBedrockSsoRegion` and `inferenceBedrockSsoAccountId` follow the same approval rule, so check them too if in-app AWS sign-in settings haven't applied.

**Check 3: the value itself.** `inferenceBedrockBaseUrl` is a string, available since version 1.2581.0, that directs the app to a VPC endpoint or a gateway proxy. Write `https://`, then the host, then any path the host needs. For Amazon's Bedrock Mantle hosts, that path is `/anthropic`.

**Alternative fix.** Move the key out of bootstrap delivery. Neither the origin limit nor the approval step applies to a value set in an MDM (mobile device management) profile, the local configuration file or the Enterprise Admin Console:

```xml
<key>inferenceBedrockBaseUrl</key>
<string>https://bedrock-proxy.example.corp</string>
```